The troubleshooting guide in Task 4 of the initiating-coverage skill (`anthropics/financial-services`) addresses three problems with how a chart is laid out and saved. For a pixelated chart, it sets `dpi=300` in `plt.savefig()`. For labels or titles cut off at the edges, it adds `bbox_inches='tight'` to `plt.savefig()`. For too much white space around the chart, it calls `plt.tight_layout()` before saving.

```python
plt.tight_layout()
plt.savefig('chart_28_dcf_sensitivity_heatmap.png', dpi=300, bbox_inches='tight')
```